**Checklist for a safe refresh worker**

*What should I verify so our worker never replays a spent Claude Linked billing refresh token?*

A refresh token resent more than 30 seconds after its first use ends the customer's connection, so check three things.

First, automatic retries are off for the refresh request, both in your HTTP client and in any proxy. Second, a single service does the refreshing, with one refresh at a time per customer. Replicas need a shared lock, held from the moment they read a customer's stored tokens until the new ones are stored. Third, the new refresh token is saved before the new access token gets used.

All of this concerns Linked billing in Claude Platform OAuth, a Beta Service.